**`POST /v1/sessions` (Create Session, Claude API beta)**

`POST /v1/sessions` creates a Managed Agents session. Two body parameters are required. `agent` identifies the agent that the session runs. `environment_id` is the ID of the environment, the resource that defines the container configuration for the session, and it must be a string of 1 to 128 characters. All remaining body parameters, such as `title`, `metadata` and `budget`, are optional. A minimal request, with placeholder IDs:

```http
POST /v1/sessions

{
  "agent": "AGENT_ID",
  "environment_id": "ENVIRONMENT_ID"
}
```